**Q: Ways to create a subagent in the Claude Agent SDK?**

There are three. A subagent is a separate agent instance that the main agent spawns for a focused subtask, and it can come from any of these places:

1. **Your code.** Pass the `agents` parameter in the options of your `query()` call. This works in both the Python and TypeScript SDKs.
2. **The filesystem.** Write each agent as a markdown file in a `.claude/agents/` directory.
3. **The built-in one.** Claude can invoke the `general-purpose` subagent through the Agent tool at any time, and you define nothing.

For an application built on the Claude Agent SDK, the first option, the programmatic `agents` parameter, is the recommended one.